"A product manufactured in China and sold in the EU needs CNIPA and EP analysis, not a US claim chart." Claude is given that line to use when a patent matter reaches beyond the United States, together with a caution that infringement and validity calls need review specific to the jurisdiction, even though issues surfaced by a US analysis can still be flagged. The premise is that US tools (all-elements rule, doctrine of equivalents, prosecution history estoppel, §284/§289 damages) do not carry over abroad. The guidance sits in infringement-triage, a skill in the ip-legal plugin of Anthropic's claude-for-legal repository.